**Our lockfile pins `voyageai` at 0.3.2 and we're about to switch to a key from MongoDB Atlas. Can the pin stay?**

It has to move. A model API key from MongoDB Atlas requires version 0.3.7 or later of `voyageai`, the official Python package for Voyage AI embedding models, so 0.3.2 is too old, as is anything else below 0.3.7. One command covers both a first install and an upgrade:

```bash
pip install -U voyageai
```

After running it, update the pin in your lockfile so that deployed environments also get at least 0.3.7. Once the newer package is in place, you can create a client with `voyageai.Client()` and embed text with a model such as `voyage-4` using the Atlas key.